**Position in the prompt decides how a token is reported**

Consider a support bot on the Claude API whose policy handbook is marked for prompt caching, followed by a customer's new question. The handbook tokens are reported as `cache_creation_input_tokens` while they are being written and as `cache_read_input_tokens` when they come from an existing entry. The question sits later in the prompt, is not eligible for caching, and is counted under `input_tokens`. What separates the two groups is the last cache breakpoint, the final position at which `cache_control` takes effect in that request.